An account manager at a design agency shares a Slack channel with a client company and notices that Claude won't help there, though it answers in internal channels. The channel is a Slack Connect channel, one a workspace shares with another company, and Claude Tag, Claude working in Slack, treats these differently. It replies there only when the channel's `How should Claude work in channels with guests` value, set on the channel or inherited, is `Channel only` or `Full access`. An Owner of the Claude organization, or on Enterprise a Claude Tag admin, can choose `Channel only`; only an Owner can choose `Full access`. Even then, Claude Tag works with limited access in that channel and can't keyword-search public channels from it. Separately, Claude Tag is off by default wherever a Slack guest is present.